**Briefing: Workload Identity Federation reaches general availability**

*What happened.* On June 17, 2026, Anthropic announced that Workload Identity Federation (WIF) was generally available on the Claude Platform. WIF lets a workload authenticate with an identity that it already holds rather than with an API key.

*Coverage.* Every Claude API endpoint is covered. That includes calls that reach the endpoints through Anthropic's first-party SDKs and through Claude Code. On the identity side, any OIDC-compliant identity provider is compatible.

*Interactive use.* WIF is meant for workloads. Interactive sessions are served by a separate command:

```
ant auth login
```

According to Anthropic, the pairing of WIF for workloads with `ant auth login` for interactive sessions means that developers never have to handle a static API key when building with the Claude Platform.

*Intended audience.* Anthropic describes a wide range of users, from a two-person startup running GitHub Actions to an enterprise with detailed credential policies. Its stated point is that either kind of organization can now authenticate with the Claude Platform the same way it authenticates with the rest of its stack.

*Operation at scale.* Larger organizations can manage federation configuration entirely through code. The announcement included new Admin API endpoints for creating and updating three kinds of object: issuers, service accounts (the per-workload identities on the Claude Platform) and federation rules (which bind an external identity to a service account).